**Q: So my Managed Agent keeps forgetting stuff, and I've now heard of both memory stores and this Dreaming thing. Honestly I can't tell which one I need. How do I choose?**

A: Anthropic's "Agents that remember" workshop gives a rule for each. Reach for a memory store when the agent needs to carry state across sessions right now. A store is a persistent filesystem that a Claude Managed Agent reads and writes from one session to the next. Reach for Dreaming in two cases: when you want the agent to reorganize its memory store to make it more effective, or when you have additional transcripts that you want it to remember from. Dreaming is a batch job that reads an existing store and past transcripts and writes a new store.